Hana maintains the assistant inside a design agency's desktop app. It started with one connection and now talks to five outside services, and replies have grown slow and heavy. She has read about two separate ways to trim context and wonders whether they work together when many servers are involved.

According to Anthropic, they do. The first pattern for Model Context Protocol (MCP) clients is tool search, which defers loading tool definitions and lets the agent search the catalog at runtime for the tools it needs. The second is programmatic tool calling, which handles tool results in a code-execution sandbox so only the final output reaches the model. Anthropic says these two compose naturally across multiple MCP servers. The combined effect it describes is leaner context, fewer round-trips and faster responses, so Hana can apply both across her five connections.